The `list` method of `client.files`, in the Claude API TypeScript SDK, yields the files stored in the Files API, the service that holds uploads for use in Messages API requests. A `for await` loop receives one entry per iteration, and each entry carries an ID, a filename and a size in bytes. Calling it costs nothing, since listing is a free file operation. It needs `@anthropic-ai/sdk` 0.119.0 or later and no beta header.

```typescript
for await (const f of client.files.list()) {
  console.log(`${f.id}: ${f.filename} (${f.size_bytes} bytes)`);
}
```